**`client.beta.messages.toolRunner()`**

`client.beta.messages.toolRunner()` starts the beta tool runner in the Claude TypeScript SDK, which handles the exchange of tool calls and results internally. Pass it `model`, `max_tokens`, `messages` and `tools`. Awaiting the runner yields the final message once all tool calls have settled, and the answer is in its `text` blocks. Here `client` is the SDK client, and `weatherTool` and `forecastTool` are tools made with the `betaZodTool()` helper.

```typescript
const runner = client.beta.messages.toolRunner({
  model: "claude-sonnet-5",
  max_tokens: 1024,
  messages,
  tools: [weatherTool, forecastTool],
});

const finalMessage = await runner;
for (const block of finalMessage.content) {
  if (block.type === "text") console.log(block.text);
}
```